**Q: I'm writing a parser for Anthropic's `GET /v1/organizations/analytics/usage`. What fields come back?**

This endpoint of the beta Usage and Cost Analytics API returns four top-level fields: `data`, `has_more`, `next_page` and `data_refreshed_at`. Every row inside `data` has `starting_at` and `ending_at` (the period covered), `group` (the dimensions, such as `model`) and `usage` (the metrics). A `usage` object looks like this:

```json
{
  "uncached_input_tokens": 1284500,
  "cache_creation": {
    "ephemeral_1h_input_tokens": 0,
    "ephemeral_5m_input_tokens": 215300
  },
  "cache_read_input_tokens": 3200000,
  "output_tokens": 891000,
  "total_tokens": 5590800,
  "server_tool_use": {
    "web_search_requests": 12
  },
  "requests": 4210
}
```

Two members are nested objects: `cache_creation` holds two token counts, and `server_tool_use` holds `web_search_requests`. The request count, `requests`, sits directly under `usage`.